**Malformed events under `axt-verify`**

`axt-verify` has to reconstruct a leaf, the committed log entry, from every Access Transparency event it checks against the transparency log (beta). A malformed event makes that impossible, and the tool exits with status `1`. Examples include:

- a documented field whose value is not a string
- a field name that occurs twice
- a missing `type`
- a `type` that is an unrecognized variant of an Access Transparency type